# Troubleshooting: problems while swapping a Claude Enterprise Admin API key

These entries cover an Enterprise Admin API key, the scoped credential that programs use to manage a Claude Enterprise organization.

## The new key returns `403 Forbidden`

**Cause:** The new key lacks a scope that the endpoint needs. The error message names the scopes that the endpoint accepts.

**Fix:** Scopes can't be added to an existing key, so create another key with every scope the program needs. Send it in the request header:

```
Authorization: Bearer <credential>
```

The `x-api-key` header also accepts a key. Leave the old key in place for now. Deletion comes only after the program runs on the new key and you have seen its calls succeed, so a scope mistake found at this stage still leaves the old key available.

## The old key is still listed long after the switch

**Cause:** An Enterprise Admin API key doesn't expire. Waiting won't remove it.

**Fix:** Once the program's calls succeed with the new key, delete the old one yourself.

## You can't find the old key in the Claude Console

**Cause:** The place to delete an Admin API key depends on its kind. The Claude Console is where Console Admin API keys, which belong to Claude Console organizations, are deleted. Enterprise keys are deleted in claude.ai.

**Fix:** Sign in to claude.ai, open **Organization settings**, and choose **API**. That is the API settings page, at https://claude.ai/admin-settings/api-access, and the old Enterprise Admin API key is deleted there. Keys created under Centralized Management, which work across all organizations under a parent organization, are deleted on the API keys page of admin.claude.com instead.